Logging code for the Claude API can record the workspace of each request, even when it is the default workspace, from one response header. Its value is the `wrkspc_`-prefixed ID that the API key or access token resolved to. Such code should tolerate a missing value, because a failure before authentication completes (a 401, for instance) or a credential with no workspace (Admin API requests, for instance) produces no such header. The header is named `anthropic-workspace-id`.